Writing a handoff memo for a clinic case requires the clinic's settings, its deadlines and the record of client contact. In Anthropic's legal-clinic plugin these live in three places:

```
~/.claude/plugins/config/claude-for-legal/legal-clinic/CLAUDE.md
~/.claude/plugins/config/claude-for-legal/legal-clinic/deadlines.yaml
~/.claude/plugins/config/claude-for-legal/legal-clinic/client-comms/[case-id]/log.md
```

The first holds the clinic profile, semester dates, practice areas and supervision style. The second holds active deadlines grouped by case, and the third holds one case's communications history. Together with the clinic's case files, intake summaries and student roster, they form the context loaded by the `/semester-handoff` skill.